A freelance developer has taken on a client project that needs phone and messaging features. She already writes most of her code in Claude Code and wants help with Twilio inside that same tool, without switching back and forth to a browser for reference material.

The Twilio plugin on the Claude plugin marketplace is made for this. Its listing, at claude.com/marketplace/plugins/twilio-developer-kit, says it lets developers build on Twilio from Claude Code. The plugin includes two things. The first is Twilio's skills, which give an AI coding agent procedural knowledge about Twilio's APIs. The second is the Twilio docs MCP server. Because both come in the one plugin, she gets the skills and the docs server together. The listing page offers an install option and a link to view the plugin's source.